**Q: One resume wasn't enough for my output. What does the full loop look like, and when does it stop?**

A turn under Resumable Messages (Claude API beta, header `resumption-2026-10-08`) can pause several times. Continue for as long as the latest response has `stop_details.resumption` with the type `available`, which means it carries a resumption token. Each pass has three steps:

1. Add that response's `content` to the turn's `assistant` message at the end of `messages`.
2. Put that response's token in `resumption.token`. Use the token from the newest response each time.
3. Resend the request, modifying only the fields that are permitted to change between requests.

Exit once `stop_details` has no `available` token, then check `stop_reason`. Every served request is billed, so also stop at a limit of your own.